Telling whether a build stage finished in the Code Modernization plugin depends on which stage ran. A reimagined system, found in `modernized/$system-reimagined/` with acceptance tests for each service, counts as complete once its `CLAUDE.md` handoff exists; no transformation notes should be expected there, since reimagine never writes them. A transformed module under `modernized/$system/<module>/` is instead complete when it holds `TRANSFORMATION_NOTES.md`, the transform stage's marker. In both paths `$system` stands for the name of the system being modernized.